Fatima built a tool that schedules Zoom onboarding calls for new hires at a logistics company. Her meeting-creation function works, and she would like to throttle it without rewriting its body. The meeting-automation guide in the partner-built Zoom plugin for Claude shows how: build a limiter with the JavaScript `bottleneck` library, then pass the existing function to the limiter's `wrap` method.

```javascript
const Bottleneck = require('bottleneck');

const limiter = new Bottleneck({
  minTime: 100,  // 10 requests per second max
  maxConcurrent: 5
});

const createMeetingLimited = limiter.wrap(createMeeting);
```

The call `limiter.wrap(createMeeting)` returns a rate-limited version of the meeting-creation call, stored here as `createMeetingLimited`. Fatima leaves `createMeeting` as it is and has the rest of her tool call `createMeetingLimited` instead, so those requests follow the limiter's settings of `minTime: 100` and `maxConcurrent: 5`.